**Q: Claude Code works for me otherwise, so I expected Artifacts to work too, but it says `Artifacts need a claude.ai login`. Is the feature broken?**

That message is an authentication error, and its text states the requirement: Artifacts in Claude Code require a claude.ai login. It reports a sign-in condition, so treat it as a question of how you are authenticated. The message names a claude.ai login specifically, so that is the sign-in to check for when `Artifacts need a claude.ai login` appears in Claude Code.